**Q: Our team runs Sonnet 5 today. A coworker told me Claude Sonnet 5.5 is cheaper because Anthropic cut the token price. Is that what happened?**

No, the per-token price stayed the same. Claude Sonnet 5.5 carries the same price as Sonnet 5, $2 / $10 per million tokens. Your coworker may be thinking of a different claim: Anthropic says Claude Sonnet 5.5 costs up to 30% less for most work at that unchanged price. Both qualifiers matter, since 30% is an upper figure and the claim covers most work rather than all of it. Anthropic also calls Sonnet 5.5 "a clear upgrade over Sonnet 5" and says it generates output more than 30% faster.